# Worked example: paging through 45 service account memberships

Suppose a workspace has 45 service account memberships to list, and an administrator fetches them with the Claude API's beta organization endpoint List Service Account Workspace Members. `$ANTHROPIC_API_KEY` holds an OAuth access token with the `org:admin` scope, not an Admin API key, which the endpoint rejects.

The first call has no query parameters:

```bash
curl https://api.anthropic.com/v1/organizations/workspaces/$WORKSPACE_ID/service_accounts \
    -H 'anthropic-version: 2026-10-21' \
    -H "Authorization: Bearer $ANTHROPIC_API_KEY"
```

With `limit` unset, the page size is the default of 20. The response object has `data`, an array of `BetaServiceAccountWorkspaceMember` objects, and `next_page`, which is a string here because more results remain.

That string is an opaque cursor, so it is passed back unchanged. The administrator saves it as `NEXT_PAGE` and sends it in the `page` query parameter:

```bash
curl -G https://api.anthropic.com/v1/organizations/workspaces/$WORKSPACE_ID/service_accounts \
    --data-urlencode "page=$NEXT_PAGE" \
    -H 'anthropic-version: 2026-10-21' \
    -H "Authorization: Bearer $ANTHROPIC_API_KEY"
```

At 20 results per page, 45 memberships span three pages of 20, 20 and 5. The administrator repeats the call with each new cursor and stops when `next_page` comes back null, the signal that no more results exist.

A larger page size shortens the job. `limit` accepts any number from 1 to 100, so adding `?limit=100` to the first URL makes the page big enough for all 45 entries. A workspace with more than 100 memberships to list needs the cursor whatever limit is chosen.